Whether an experiment calls for bulk RNA-seq or for single-cell RNA-seq, one plugin in the Claude marketplace lists support for either modality. That plugin is Synthesize Bio, which Claude uses to produce and analyze gene expression data from a "virtual human," with the expression profiles generated by the platform's Gene Expression Model (GEM).